**Found a call with `model="claude-2.1"` and `temperature=0.2` during our Python SDK 1.x upgrade. Can I just tuck the temperature into `extra_body` and move on?**

Not yet. That call pins a retired model, so it needs a replacement model before anything else, and the replacement decides whether `temperature`, `top_p` or `top_k` survives. The same order applies to any model that its platform has retired.

Suppose you choose `claude-opus-5-6`. Claude Opus 4.7 and later return a 400 for any request carrying one of those parameters, so the setting gets deleted. Suppose you choose `claude-sonnet-4-6`. Claude Sonnet 4.6 accepts them on API version `2023-06-01`, so `extra_body={"temperature": 0.2}` is an option if the code visibly depends on that value. In `anthropic` 1.x the plain `temperature=` keyword raises a `TypeError` either way.